Planning a sprint, a freelance developer named Owen pencils in a small task: let Claude answer from a client's long training guide by sending only the useful parts. He assumes this means editing the prompt template and nothing else.

What he is describing is Retrieval Augmented Generation (RAG), and it involves two extra pieces of implementation work that his estimate should cover. One is a preprocessing step that breaks the guide into chunks, the smaller pieces of text that can be included individually. The other is a search mechanism that decides which chunks count as "relevant" to a given question. Only with both in place can his application assemble a Claude API prompt holding the question and the selected chunks. The preprocessing step also requires choosing among many possible ways to chunk text.